A platform engineer at a research lab runs a small bridge: colleagues connect over the web, and for each one it launches a separate local program and forwards their requests to it. She has to keep matching incoming requests to the right running program.

Her bridge is a Model Context Protocol (MCP) gateway from HTTP to stdio that spawns one subprocess per session. It is the residual case in SEP-2567 (created 2026-03-11, Final status), the proposal that removes sessions and the `Mcp-Session-Id` header. Other gateways can drop sticky routing once their upstreams are stateless or keep state under explicit handles, but hers needs a different correlation key.

The SEP names the options: route by authenticated principal, by a cookie, or by a gateway-issued header. It treats the choice as a transport-layer concern and does not define it, so she faces a designed replacement and not a mechanical edit.